**Keeping marketplace entries installable**

Marketplace maintainers avoid the Claude Code refusal "its marketplace entry path does not stay inside the marketplace directory" by following two habits. First, use a simple relative path with forward slashes, like `./plugins/my-plugin`; a backslash after the leading `./` is refused on macOS and Linux. Second, make sure every symlink along that path targets a location within the marketplace directory. Both habits apply to the value of the entry's `source` field.